Resource arguments in the Anthropic Terraform provider (beta) can have a different shape from Claude API request bodies. An agent's `tools` entries show the difference, since Terraform keys each one by its type:

```hcl
{ agent_toolset_20260401 = {} }
```

Take arguments from each resource's page on the Terraform Registry or from `docs/resources/` in the provider's repository, `anthropics/terraform-provider-anthropic`. That repository also keeps working configurations in `examples/`.